**Counting how many blocks a citation covers**

Subtracting one number from another tells you how many text blocks a search result citation spans. A range of 2 to 4 covers the third and fourth blocks, two in total, because positions start at 0 and the upper bound is left out. A `search_result` block with a lone text block yields 0 to 1, and the upper number always exceeds the lower. In the Claude Messages API these bounds are `start_block_index` (first cited block) and `end_block_index` (exclusive end) on a `search_result_location` citation.